**`cache_creation_input_tokens`**

`cache_creation_input_tokens` is a field in the usage stats of a Claude API response. It reports how many tokens the call wrote to the prompt cache, the store that prompt caching keeps for reusing context. The field is the one to look at after the first call with `cache_control`, which creates the cache entry. With the Python SDK, where `response` is the result of `client.messages.create(...)`, it is read like this:

```python
response.usage.cache_creation_input_tokens
```